Ivan runs a home lab server and lets Claude execute shell commands on it. He wants a warning before anything that wipes disks, gains root access or opens up permissions.

For rules with `event: bash`, which match Bash tool commands, the hookify plugin's writing-hookify-rules skill in Anthropic's claude-plugins-official repository lists common regex patterns in three groups. Dangerous commands are `rm\s+-rf`, `dd\s+if=` and `mkfs`. Privilege escalation is `sudo\s+` and `su\s+`. Permission issues are `chmod\s+777` and `chown\s+root`.

Because `|` means OR in a regex, Ivan can join several patterns in one rule, as the skill's example does:

```markdown
---
event: bash
pattern: sudo\s+|rm\s+-rf|chmod\s+777
---

Dangerous command detected!
```

A complete rule also needs the required `name` and `enabled` fields.